Priya is the only lawyer at a mid-sized logistics company, and in one week she receives a supplier's services contract, a confidentiality agreement from a prospective partner and a software subscription. She wants each one checked against the positions her own team takes, without picking a different tool every time.

The `review` skill does this. It belongs to the Commercial Counsel plugin (commercial-legal) in Anthropic's claude-for-legal GitHub repository and is invoked as `/commercial-legal:review`. Given an inbound vendor agreement, NDA or SaaS subscription, it compares the document with the team's playbook, works out which specialised skill fits (vendor-agreement-review, nda-review or saas-msa-review), and brings the results together in a single memo. Like every output of the plugin, that memo is a draft for attorney review, not a legal conclusion.